An access token printed by `gcloud` authorizes the removal of a workspace from a telemetry destination's list when Claude is used through Google Cloud. Set `ANTHROPIC_GOOGLE_CLOUD_PROJECT`, `DESTINATION_ID` and `WORKSPACE_ID`, then send:

```bash
curl https://claude.googleapis.com/v1/projects/$ANTHROPIC_GOOGLE_CLOUD_PROJECT/locations/global/claudeOrganization/invoke/v1/organizations/telemetry_destinations/$DESTINATION_ID/workspaces/$WORKSPACE_ID \
    -X DELETE \
    -H 'anthropic-version: 2026-10-21' \
    -H "Authorization: Bearer $(gcloud auth application-default print-access-token)"
```

That command is the Google Cloud (Anthropic managed) form of Remove a Telemetry Destination Workspace, a beta endpoint of the Claude API.